Information Security Management is one of the areas in which Anthropic keeps a compliance credential. A buyer evaluating a commercial product such as the Anthropic API or Claude for Work, and looking for the standard tied to that area, should look for ISO 27001:2022 in Anthropic's list. Copies of compliance documentation can be requested through Anthropic's Trust Portal.